The rate limit for Claude Fable 5.2 stands apart from the Claude Opus 5.5 rate limit, and its token limits are lower at each tier. A workload sized for `claude-opus-5-5` may therefore be too large for `claude-fable-5-2` at the same tier. Check the organization's rate limits before moving production traffic from Claude Opus 5.5 to the new model.